"It's fixed, so the old key is dead now, right?" A developer at a 3D-printing bureau had pasted the wrong secret into the deployment that lets Claude see the print queue. The log showed `HTTP 401 Unauthorized`, and she swapped in the right one.

The old key is still alive. The tunnel client of a Claude Enterprise MCP tunnel needs a connect token. When a setup token or another kind of key was stored in its place, replacing it in the install leaves that credential valid.

It should be revoked, in the right order. Revoking cuts off anything else that uses the key, so she first checks for other uses, such as another script or deployment at the bureau, and then revokes it.